**Can I find out what kinds of artifacts people in my organization made on a particular day? I thought the Claude API's analytics might cover that, but I'm not sure.**

Yes, it does. The Claude API has a beta endpoint called Get Artifact Activity, which belongs to the organization analytics API. You call it with an HTTP GET request to this path:

```
GET /v1/organizations/analytics/artifacts
```

The endpoint returns artifact-creation activity for a given day. The results are broken out by MIME type, the label that identifies a piece of content's format, and that breakdown tells you which kinds of artifacts were created on that day. Note that Get Artifact Activity is documented among the Claude API's beta endpoints.